`workflow_run_id` is filled in only on threads that a workflow run created in Claude Managed Agents (beta). Session threads have two origins: each agent in a multiagent session gets its own thread, and workflow runs create threads as well. On every thread that is not part of a run, the field is empty, which means `null` in the API, `None` in Python and Rust, `nil` in Ruby, `Optional.empty()` in Java and `""` in Go.